Keeping a vector database between sessions takes a single pickle file in the Claude Cookbook's RAG (retrieval augmented generation) guide from July 2, 2024. That file contains the embeddings, the chunk metadata and the cache of query embeddings, which is stored as a JSON string and has to be parsed on the way back in. Writing is done in Python by `SummaryIndexedVectorDB.save_db()`, which first calls `os.makedirs` with `exist_ok=True` so the folder exists. Restoring is the job of `load_db()`, whose core lines are:

```python
with open(self.db_path, "rb") as file:
    data = pickle.load(file)
self.embeddings = data["embeddings"]
self.metadata = data["metadata"]
self.query_cache = json.loads(data["query_cache"])
```